A hook or MCP server defined only on a worktree's checked-out branch is not the one a Claude Desktop worktree session reads when it runs Claude Code 2.1.275 or later. The session takes hooks, MCP servers and project settings from the project folder the user opened. That folder's `.mcp.json` and `.claude` config cannot be modified when the session runs outside the folder. Claude Desktop v2.16120.0 reported this Code tab change on 2026-09-29, with Windows SSH hosts now included.